**Guided summarization versus examples as routes to a format**

Guided summarization obtains a formatted summary by stating a framework of categories in the prompt. It is not the only way to reach that format. The Claude Cookbook guide "Summarization with Claude" (August 2024), which uses `claude-sonnet-5-5`, notes that the same formatted output could likely be accomplished by giving Claude examples instead, as in multi-shot prompting, where sample documents and their summaries are appended to the prompt. The guide words this as likely and does not present it as guaranteed.